**Q: A teammate told me the Firebase plugin for Claude Code can check our security rules as well as touch the data. Is that true?**

Your teammate is right. The Firebase plugin, which connects Claude Code to Google Firebase, provides security rules validation. Its listing in the Claude plugin marketplace mentions this together with project configuration tools for Firebase projects. These two features come in addition to the plugin's other capabilities, such as Firestore document operations (get, delete and query), Realtime Database reads and writes, and user authentication management.